An `org:admin` OAuth token is the credential for the Workload Identity Federation (WIF) endpoints of the Claude Admin API, which cover service accounts, federation issuers and federation rules. It is needed for reads as well as writes, because these endpoints reject Admin API keys in both cases. The Anthropic SDKs and the `ant` CLI send the token from `ANTHROPIC_AUTH_TOKEN`. Anthropic grants the scope only to users and service accounts that have the admin role.